**Can one heavy user drain credits for a whole self-serve Claude Enterprise team?**

*We're brand new to self-serve Claude Enterprise. One of our engineers basically lives in Claude Code all day. Could that end up affecting the rest of us?*

Yes, it can. A self-serve Enterprise organization buys usage upfront as credits, and every member draws from that single shared balance. When your engineer uses a lot, the pool empties faster for everybody. If the balance reaches zero, usage stops for the entire organization, not just for the heavy user, until an Owner purchases more credits.

This shared pool is why monitoring and spend limits matter on self-serve plans. Watch the balance in Organization settings > Usage, and consider an individual spend limit for your engineer.